Oliver, a frontend developer, never reaches for the Escape key in his editor; he taps `jj` to leave INSERT mode. With Vim mode enabled in Claude Code, tapping `jj` only puts two letters in his prompt. He spent a while in the Claude Code keybindings file trying to fix it and got nowhere.

The keybindings file is the wrong place. It changes which keys Claude Code responds to, but Vim motions can't be remapped through it. For a two-key INSERT-mode sequence such as `jj` that should act as Escape, Claude Code has a separate setting called `vimInsertModeRemaps`, and it belongs in user settings. Oliver can drop his attempts in the keybindings file and set `vimInsertModeRemaps` in his user settings to map `jj` to Escape for the Vim-style editing mode of the prompt input.